A small relay service for a museum audio guide receives Claude's response piece by piece and forwards each piece straight to a kiosk. It runs in a container with little memory and never looks at the complete reply.

Of the two ways to stream in the Anthropic Python SDK, `client.messages.create(..., stream=True)` suits this relay. It returns only an iterable of the stream's events and uses less memory, because it doesn't build up a final message object:

```python
from anthropic import Anthropic

client = Anthropic()

stream = client.messages.create(
    max_tokens=1024,
    messages=[{"role": "user", "content": "Describe a sundial"}],
    model="claude-opus-5-6",
    stream=True,
)
for event in stream:
    print(event.type)
```

Should the museum later want to keep each finished reply, the other way applies: the helper `client.messages.stream(...)` provides accumulated text and the final message through `get_final_message()`.